An agent loop may send several Claude API requests to finish one task, so a per-request average does not show what the task cost. Grouping the requests by task fixes that. Within each task, output tokens, regular input tokens, tokens written to the cache and tokens read from it are summed apart and multiplied by their own rates, fetched from the pricing page rather than remembered. All of this costs nothing when the application has been logging its `usage` objects.